Backends that serve Glean searches record impressions at search time, so a caller usually has no need to report separately that a result merely appeared. An event for that purpose does exist on the feedback endpoint, `/rest/api/v1/feedback`, and it signals nothing beyond the impression. Anthropic's enterprise-search skill (claude-tag-plugins repository) lists it in its Glean API reference under the name `SEEN`, with the note that sending it is usually unnecessary.